**Checking a model ID before relying on API-side retries**

Before a team counts on the Claude Messages API to retry refusals for it, the model ID needs a check. The Sonnet IDs that qualify are `claude-sonnet-5-5` and `claude-sonnet-5-6`. Among Opus models they are `claude-opus-5`, `claude-opus-5-5` and `claude-opus-5-6`. `claude-mythos-5-1` and `claude-mythos-5-2` also qualify, along with `claude-fable-5`, `claude-fable-5-1` and `claude-fable-5-2`. These are the supported models for server-side fallback, which is in beta and needs `server-side-fallback-2026-07-01` on each request.